**What a listed Claude Tag Bundle credential shows**

Someone inspecting a Claude Tag Bundle's credentials through the Claude API sees, in Anthropic's sample 200 response, three timestamp-style fields (`created_at`, `updated_at`, `last_used_at`) and four that name or classify the item (`id`, `bundle_id`, `display_name`, `type`). Four more complete the object: `allowed_hosts`, `path_prefixes`, `read_only` and `auth`. That sample entry is an element of the `data` array returned by the beta List Bundle Credentials endpoint.